Kenji contributes to an official optional add-on for the Model Context Protocol (MCP) and has an improvement ready. He has watched changes to the main protocol wait a long time, and he is bracing for the same queue before his work can ship.

His add-on is an official extension, meaning an optional addition to the specification maintained by MCP maintainers, and SEP-2133 (Final, created 2025-01-21) delegates its review instead of requiring the core maintainers to do it. Core maintainer review is already a long process that often takes months. Delegation lets extensions evolve autonomously without that bottleneck.

In practice, a new version of an extension MAY be published without core maintainer review, and a non-breaking enhancement needs no new SEP. Kenji takes it to the extension repository maintainers. SEP-2133 preserves the design as accepted, and the current specification is authoritative for later changes.